**I'm defining a type for the response from validating an external key. Which fields come back?**

Three fields come back from the Claude API's Validate External Key endpoint in the beta organization API:

- `type` is always `"external_key_validation"`, which is also its default value.
- `status` is either `"success"` or `"failure"` and reports the outcome of Anthropic's encrypt/decrypt roundtrip against your KMS (key management service) key.
- `error` is a string or null, and it holds the error message when `status` is `failure`.

An example body with all three fields looks like this:

```json
{
  "error": "error",
  "status": "failure",
  "type": "external_key_validation"
}
```

Model `error` as nullable in your type.